An Anthropic organization in Claude Models on Google Cloud (Anthropic managed) is tied to one Google Cloud project, and each project has its own. For every additional project, repeat account setup starting from step 2, which enables two services:

```bash
gcloud services enable claude.googleapis.com \
  anthropic-managed-claude.cloudpartnerservices.goog \
  --project=my-project-id
```

Replace `my-project-id` with the new project's ID. After that, continue through the remaining setup steps, including the one that sets up the Anthropic organization.